**Markup hidden inside a logged message**

Nobody controls what customers type into a Claude-powered app or into a complaint about it. Some of those messages contain HTML, and a few may contain a `<script>` element. If such a message is chosen as an eval test case and concatenated into a homemade HTML review page, the reviewer's browser executes it on load. For this reason, case text drawn from production transcripts, support tickets or logs is handled as untrusted text throughout the review of an eval's inputs.